**Response headers on success and on failure (Claude API PHP SDK)**

Code that tracks rate limits needs headers whether a Claude API call succeeds or throws. For a failed call, the Claude API PHP SDK keeps them on the caught exception's `$e->response`. For a successful one, make the request through `->raw`, which returns the HTTP response, and pass the header name to `getHeaderLine()`.

```php
$response = $client->messages->raw->create([
    'model' => 'claude-opus-5-6',
    'maxTokens' => 1024,
    'messages' => [['role' => 'user', 'content' => 'Hi there']],
]);

$remaining = $response->getHeaderLine('anthropic-ratelimit-requests-remaining');
$tokensReset = $response->getHeaderLine('anthropic-ratelimit-tokens-reset');
```